**Q: Our chat UI saves just the return value of the `pause_turn` loop, and transcripts seem to begin midway through Claude's work. Bug on the API side?**

That's expected. When the Claude Messages API pauses a server-tool loop with `stop_reason` `pause_turn` and you continue it, the last response contains only the final part of the turn. The earlier parts are in the paused responses. Hold on to those whenever you want to display the full turn or carry the conversation forward. In Python, with `turn_parts = []` set before the loop, record each response inside it:

```python
turn_parts.append(response)
if response.stop_reason != "pause_turn":
    return turn_parts
messages.append({"role": "assistant", "content": response.content})
```

Send back the container ID too if a paused response has a `container`. For requests that enable Resumable Messages (beta), follow that feature's continuation steps.